**Q: What confidentiality marking does the claude-for-legal privacy plugin put on its drafts, and does it appear on everything?**

The privacy-legal plugin's practice profile template sets a work-product header by role. It is prepended to DPA (data processing agreement) reviews, PIAs (privacy impact assessments), reg-gap analyses, policy-monitor sweeps and triage outputs.

For a lawyer or legal professional:

```
PRIVILEGED & CONFIDENTIAL — ATTORNEY WORK PRODUCT — PREPARED AT THE DIRECTION OF COUNSEL
```

For a non-lawyer:

```
RESEARCH NOTES — NOT LEGAL ADVICE — REVIEW WITH A LICENSED ATTORNEY BEFORE ACTING
```

Externally facing deliverables omit the header. Those are DSAR (data subject access request) response letters, regulator responses and client communications. Users are told to confirm the correct marking for their jurisdiction and matter before sending.